**Q: If we deploy our EDR sensor for Claude Cowork, does it also watch the cloud sandbox in the new unified Claude experience?**

No. Your device management (MDM) tool can run your endpoint detection and response (EDR) sensor inside the virtual machine (VM) on a user's computer, and this capability is in beta. Its coverage is limited to that local VM.

The cloud sandbox is a different machine. In the new unified Claude experience, available on Enterprise plans as Chat and Cowork unified, each conversation that needs to run a longer task gets its own virtual machine in the cloud. Anthropic manages that virtual machine, which is why your EDR sensor doesn't cover it.